The `agent_with_overrides` form lets a Claude Managed Agents session (beta `managed-agents-2026-04-01`) override settings that its agent was created with. It is one way of writing the session's `agent` field, and it covers the agent's `model`, `system` (the system prompt) and `tools`. The override is limited to that session only. The form does not remove the need for an agent: one must already exist, created through `POST /v1/agents`.